# Change review: first device profile for Claude Desktop v6.28899.2

**Proposed change.** The fleet (macOS, Linux and Windows with WSL) was configured through Setup and has no device profile. The request is to update to v6.28899.2 (2026-11-19) and deploy a profile with one key, `sshHostSandboxUnavailable`, set to `refuse`.

**Comment 1: the key is valid.** It shipped in this release as a Beta enum governing what happens when the sandbox cannot start on an SSH host, with `warn` and `refuse` as its values. For non-MDM or Bootstrap delivery the equivalent was:

```json
{
  "codeSurface": {
    "sshHostSandboxUnavailable": "refuse"
  }
}
```

**Comment 2 (blocking): the profile is incomplete.** In this version, a profile with this key or with `autoModeRules` replaced whatever was configured in Setup. Add everything the devices need, such as the provider connection.

**Comment 3 (blocking): WSL.** A computer's first device profile, whatever it held, blocked WSL sessions until `disableWslSessions` was `false` machine-wide.

**Comment 4 (blocking): shell networking.** Because these machines were configured in Setup, the profile would cut network access for Code's shell commands on macOS and Linux. Set `coworkEgressAllowedHosts` in the profile.

**Comment 5: retention, before the update.** If `chatSessionRetentionDays` or `coworkSessionRetentionDays` is in use, note that renaming, pinning, moving to a project, and toggling a connector or tool no longer counted as activity in this release. The app could permanently delete sessions kept that way soon after updating. Preserving them meant raising all three periods to 3650 days first, in whichever configuration sets them.